**Finding which insurance claims got worse**

"The average went up, but did water-damage claims get worse?" asks the developer of a claim-intake assistant on the Claude API. An overall score can't answer that. During an eval hillclimb, where each round's change produces a new variant of the app, a custom results page (HTML built alongside `report.html`) answers it with its second table. That table follows the variants table and has one row per eval case. Every variant's score appears side by side in the row, with rises and falls marked. The table is either sortable or grouped by `tags[0]`, the case's first tag, with a mean for each group. If the first tag names the claim type, water damage gets its own mean. Per-case scores come from `trajectory/scores.tsv`, which the report builder writes.